"Enforcement posture" is Part 4 of the cold-start interview in the ip-legal plugin (anthropics/claude-for-legal) and is budgeted at 2-3 minutes. It asks where the practice lands on an apparent infringement and offers three options. Aggressive means sending cease-and-desist letters early and being willing to file. Measured means starting with a soft letter or outreach and escalating only if ignored or if commercial impact is real. Conservative means asserting only when filing is probable and the business has signed off on the fight.